**What a `desktop_config` write returns**

A write to the Admin API's `desktop_config` endpoint, the POST that replaces a Claude Desktop deployment's configuration, responds with the stored document when it succeeds. The document's `version` integer increases with every change. A write that sends back `config`, `status` and `group_settings` exactly as they were read is not a change, so it doesn't create a new version.